The Primary Owner role in a Claude Team or Enterprise organization is held by exactly one person, and the current holder can transfer it. To do so, the Primary Owner clicks the Role dropdown next to the new user and selects "Primary Owner." A modal then asks for the new Primary Owner's email address, and typing it confirms and transfers ownership. These steps move the role to the other user; they do not create a second Primary Owner.